The previous kept configuration is the reference point for measuring each new Claude API cost lever. Only the first lever is compared with the original baseline; every later one is compared with whatever setup survived the last keep-or-revert decision. For that comparison to mean anything, each lever ships as a diff of its own. After the diff lands, the eval covering the affected traffic class is run again, and pass rate is read alongside cost per task.